**How to get alt text for a product photo with the Claude Files API (Python)**

Suppose an online shop wants Claude to describe a PNG. The Files API stores the picture and gives back an ID that Messages API requests can point to. It is out of beta, so call `client.files` with no beta header, using Python SDK 0.124.0 or later. It is not available on Amazon Bedrock or Google Vertex AI.

1. **Upload the picture.** Pass `file` a tuple of `(filename, content, content_type)`, the same form that a PDF upload takes. For a PNG the content type is `"image/png"`. The `id` on the returned object is the file ID.
2. **Build the user message.** Its `content` list holds a text block with the instruction and an `image` block whose source is `{"type": "file", "file_id": ...}`.
3. **Pull out the answer.** A response's `content` is a list of blocks, so filter for `type == "text"` and take the first match. The second argument to `next` supplies an empty string if no text block exists.
4. **Remove the file.** Files persist until they are deleted or reach an optional expiry, so call `client.files.delete` with the ID once the picture has served its purpose.

```python
import anthropic

client = anthropic.Anthropic()

image_file = client.files.upload(
    file=("photo.png", open("photo.png", "rb"), "image/png"),
)

response = client.messages.create(
    model="claude-opus-5-6",
    max_tokens=16000,
    messages=[{
        "role": "user",
        "content": [
            {"type": "text", "text": "Write one sentence of alt text for this photo."},
            {"type": "image", "source": {"type": "file", "file_id": image_file.id}},
        ],
    }],
)

alt_text = next((b.text for b in response.content if b.type == "text"), "")
print(alt_text)

client.files.delete(image_file.id)
```

The upload and the delete are free. The image content used in the message is billed as input tokens.